The night before sitting down with a longtime client, an advisor asks for a look at how the investments are positioned, plus an agenda and a few things to say. In Anthropic's Claude for Financial Advisors plugin, the portfolio-rebalance-review skill calls this kind of request meeting-shaped: an agenda, talking points, or what's changed since they last met. Its reasoning is that an advisor getting ready for a client meeting wants the prep doc, not this review. The skill tells Claude to cover what was asked about the portfolio and then offer the `/pre-meeting` skill for the meeting itself, rather than building an agenda or talking points into the review. The `/pre-meeting` skill builds a client review prep doc that includes an agenda and talking points.